**Finding a topic in the Zoom Video SDK for Windows skill**

Working code for the Zoom Video SDK for Windows sits in `examples/` of the partner-built Zoom plugin's `video-sdk/windows` skill. It spans session join, video rendering, screen share subscription, YUV420 and PCM capture, virtual camera and mic, cloud recording, command channel, transcription, and Win32/WinForms/WPF integration including C++/CLI wrapper patterns. Message loop trouble, build errors and common issues lead to `troubleshooting/`. For API hierarchy, error codes, delegate methods or official samples, the folder is `references/`. The architecture pattern, the 5-level singleton hierarchy and the Canvas vs raw data choice belong to the fourth folder, `concepts/`.